An MCP Server, the server side of the Model Context Protocol (MCP), contains three kinds of things: tools, prompts, and resources. The developer's own server, acting as an MCP Client, connects to the MCP Server that holds them. When an application uses several MCP Servers to provide Claude with context and tools, each of those servers is a container of this kind and calls an outside service.